Sofia, a support engineer, sometimes calls her ticket-triage agent as a helper in the middle of a Claude Code session and sometimes starts the whole session as that agent. She keeps two copies of the file, assuming its server list works only in helper form.

A single file is enough. The `mcpServers` field, which lists the MCP servers an agent gets, applies in both contexts: as a subagent spawned through the Agent tool or an @-mention, and as the main session launched with `--agent` or the `agent` setting.

When the agent is the main session, its inline server definitions connect at startup, alongside servers from `.mcp.json` and settings files. The same trust rule for the agent file's folder applies. If Sofia opens `/mcp`, a remote (HTTP or SSE) server she has used before can show the `cached` status instead.